Reasoning before a reply is not limited to the Opus, Fable, and Mythos families on Claude Platform. A developer using `claude-sonnet-4-6`, `claude-sonnet-5`, `claude-sonnet-5-5`, or `claude-sonnet-5-6` has it, and so does one using `claude-haiku-4-5-20251001` or `claude-haiku-5-5`. These six Sonnet and Haiku models all support the feature, which goes by the name thinking.